Soil-moisture calibration takes several minutes at a greenhouse automation company, and its Claude agent can check on the job only through a hand-built status tool that returns "not done yet." The Claude Messages API has a wait tool for this, used with async tools (tools whose work runs in the background while the conversation continues). Its type is `wait_20261101`, its name is `wait`, and it takes a `max_wait_seconds` parameter. Anthropic's Python async tool loop example sets that value to 600 and puts the wait tool last in `tools`, after the custom tools:

```python
MAX_WAIT_SECONDS = 600

tools = [
    # custom tools first
    {"type": "wait_20261101", "name": "wait", "max_wait_seconds": MAX_WAIT_SECONDS},
]
```

The developer's own loop answers the wait calls, since the SDK's tool runner doesn't support async tools. The chosen model must be one that supports async tools.